**Q: A result message means the agent is finished, right? I close my UI's loading state on it, but sometimes another turn starts immediately after.**

A result doesn't always mean the work is over, because user messages may still be waiting in the queue. Claude Agent SDK for TypeScript 0.3.243 added `queued_turn_count` to result messages for this situation. It gives the number of queued user sends that were still pending when the result was produced, which tells a host whether another turn and another result will follow. A count above zero means you should keep the loading state open. The field is optional, so write your check to cope with results that omit it.